Gwen keeps the books for a landscaping company. Reading reports is only half her day. She also has to fix a fuel purchase filed under the wrong heading, cancel a duplicate entry, and sign a new client up for monthly lawn care. She asks whether a Claude plugin can change records or only read them.

Windsor.ai for Finance does both. Besides reporting, the plugin can write to two of its six services. In Stripe, it can create customers and subscriptions. In QuickBooks, it can create, import, update, recategorize, void and delete transactions.

For Gwen, the misfiled fuel purchase needs recategorizing, the duplicate can be voided or deleted, and the new client becomes a Stripe customer with a subscription. The listed changes are for Stripe and QuickBooks; PayPal, Xero, Chargebee and Braintree are named for reporting.